Set Up Slack Channel, the setup request of the Claude Tag API (beta, Claude Enterprise only), behaves as an update when the Slack channel has already been set up. The errors it returns in that case are an update's errors. If the API refuses the request, the channel keeps the settings it had stored. The one qualification is the reply mode exception, which can apply after a `409` response.